To keep developers from loading a plugin, agent, or MCP server into one Claude Code run with a CLI flag, an administrator deploys `disableSideloadFlags` in managed settings. Limiting the marketplaces people may add and install from takes `strictKnownMarketplaces` or `blockedMarketplaces`. Shutting out plugin sources of the `command` kind is done with `disableCommandPluginSources`. Deciding which marketplaces' plugins the terminal may suggest calls for `pluginSuggestionMarketplaces`. Together these keys make up plugin marketplace control.